An investment firm replying to an allocator's due-diligence questionnaire or request for proposal can have Claude write the draft in that allocator's own template. Approved language and prior responses supply the content, a source is cited for each answer, and questions lacking an approved answer go to subject-matter experts. Anthropic describes this workflow in its guide "The AI investment firm" and calls it drafting questionnaires from a governed answer bank.